**Q: We're still running `claude-opus-4-6`. I've seen a structured outputs example on `claude-opus-5-6` and assumed we'd have to upgrade first. Do we?**

No upgrade is required for this feature. Structured outputs, which make Claude's response follow a JSON schema you send with the request, are supported on `claude-opus-4-6`. Seven Opus models support the feature in total:

- `claude-opus-5-6`
- `claude-opus-5-5`
- `claude-opus-5`
- `claude-opus-4-8`
- `claude-opus-4-7`
- `claude-opus-4-6`
- `claude-opus-4-5-20251101`

Pay attention to the last ID, since it includes a date suffix while the other six do not. With the Anthropic Python SDK, you set `model="claude-opus-4-6"` in `client.messages.parse()` and supply the schema as a Pydantic `BaseModel` class through `output_format`.